Stuck on a ticket titled "adoption dashboard", an internal-tools developer at a car-rental chain has code ready and nothing to authenticate with. The company is a Claude Enterprise organization, and he isn't sure whom to ask or what to ask for.

The person to ask is the organization's primary owner. The dashboard's data comes from the Usage and Cost Analytics API (beta), which reports historical token usage and cost, and a Claude Enterprise organization calls it with a key that has the `read:analytics` scope.

The primary owner takes two steps, both inside claude.ai. First, the owner turns on the Analytics API. Second, the owner creates the `read:analytics` key there. The developer can then set that key as the `ANTHROPIC_API_KEY` environment variable, which the Anthropic SDK and the `ant` CLI use for his requests.